How many tokens were trimmed from the conversation on this turn? The developer of a grant-writing assistant wants to chart that number, and has been looping over every content block in Claude's reply without finding it.

The number isn't in the content blocks. With the Claude API's beta context editing and compaction features, the Anthropic C# SDK puts context-edit metadata on a separate field of the response, `BetaMessage.ContextManagement`. The field is nullable, so code has to check it before reading. Its `AppliedEdits` collection lists the edits that were applied, and each entry has a `ClearedInputTokens` value. The pattern `is { } ctx` below does the null check and binds the value in one step, where `betaParams` is a beta request with `ContextManagement` configured:

```csharp
BetaMessage resp = await client.Beta.Messages.Create(betaParams);

if (resp.ContextManagement is { } ctx)
{
    foreach (var edit in ctx.AppliedEdits)
        Console.WriteLine($"cleared {edit.ClearedInputTokens} tokens");
}
```